**Q: A colleague told me the Tres ERP rule skill saves a handful of text files locally and that the transaction breakdown one can be skipped. True? And what are the others?**

A: True. The tres-erp-rule-suggestions skill in the TRES Finance plugin for Claude Code tells Claude to write the data it fetches to `data/<org_name>/` in the working directory, as five files:

- `org_info.txt`: org name, display name and cost basis mode
- `wallets.txt`: the organization's wallets
- `chart_of_accounts.txt`: the accounts, grouped by type
- `existing_rules.txt`: the ERP rules already in place
- `transaction_profile.txt`: transaction counts by wallet, tag, asset class and financial action

Only `transaction_profile.txt` is marked optional, and it is skipped if the user says so.